Imagine Claude Opus 4.8 explaining more than your users need. Additional prompt instructions can prevent that particular habit, but their form affects how well they work. Writing "do not over-explain", or pasting in samples of bad answers, tends to be the weaker approach. Demonstrating a suitably concise reply, known as giving a positive example, generally has more effect.